**Rebuilding a user's full MCP tool list from Compliance API events**

I assumed that when a `claude_user_settings_updated` activity has an `organization_id`, the `current_value` of its `mcp_tools_enabled` update is a complete snapshot of that user's tools. I've been overwriting my stored state with it. Is that safe?

No, the assumption doesn't hold. With `organization_id` set, `previous_value` and `current_value` may list only the tools that changed, or they may be null or absent altogether. The MCP tools setting covers all of the user's organizations, which is why some changes are recorded without their values.

Overwriting your state with a partial map would drop tools that weren't touched. A tool missing from the map of booleans shouldn't be read as disabled. For activities whose `organization_id` is null, both values are always null.